An agent that has to open URLs while it works gets that ability from the web fetch tool, which Managed Agents offers for every Claude model. The three platforms where this holds are Claude Models on Google Cloud (Anthropic managed), Claude Platform on AWS and the Claude API. Adding the agent toolset is enough, since fetching starts out enabled. A developer can still set path-free domain lists and `max_content_tokens` on the `web_fetch` entry, but cannot use `citations`, `cache_control` or `max_uses` in Managed Agents.